Malik owns a small print shop and plans to get through an AI course on his commute, just watching and reading. He has never signed up for any AI assistant and assumes that he can skip that step.

For the Claude Academy course "AI Fluency for small businesses", he needs access to a language model. Learners practice what they are learning by working directly with one throughout the course, so passive viewing leaves out the exercises. The first lesson includes an exercise called "Getting access to a language model", which takes 5–10 minutes. Malik can complete it by visiting claude.ai and creating a free account for Claude, Anthropic's AI assistant, or he can use another AI chatbot that he prefers. The course activities require no paid subscription, so the setup costs him only those few minutes.